A plant-shop support chat on the Claude Messages API reuses its long care handbook cheaply until certain moments: when a customer attaches the first photo of a wilting leaf, when the app forces an order-lookup tool, or when it raises effort for a hard question. After those turns, costs spike.

Prompt caching depends on more than matching text. To keep cache hits, `tool_choice`, image usage, the thinking configuration and `output_config.effort` must remain consistent between calls. Changing `tool_choice`, or going from no images to images (or back) anywhere in the prompt, invalidates the cache, and a new cache entry must be created.

The developer should choose one `tool_choice`, one thinking configuration and one effort value and hold them for the conversation. When a first photo arrives mid-chat, a fresh cache write is expected, visible as `cache_creation_input_tokens` in the response's `usage`.